Months of analysis used to pass before any server moved in a mid-sized cloud migration, because the assessment first had to map dependencies among applications and servers. With people doing that mapping, the number of engagements that could be scoped accurately hit what the team called "a hard ceiling" set by human bandwidth. This was the situation at the AWS consultancy Caylent in the period before Caylent Accelerate, its Claude-based agentic delivery system.